**Who can send `policy_attestations`, and with which keys?**

*Experienced with the user profiles beta, but new to attestations. Can any platform record one at creation and name the key itself?*

Neither is allowed. The optional `policy_attestations` parameter of the Claude API's Create User Profile endpoint (`POST /v1/user_profiles`) needs the `platform-efs-attestation-2026-11-05` beta header, and only platforms that Anthropic has approved for this can send it. The parameter is a map keyed by attestation key, for example `efs_edc_20261119`, and each value says how your platform established the attestation. Keys must be attestation keys that Anthropic has published; any other key is rejected. Sending a key with the value `null` records nothing on the new profile.